Year-end is approaching, and the only fundraiser at an after-school program has a request for proposals (RFP) in her inbox, a grant report due and donors to win back.

The "Fund your mission" skills in Anthropic's Claude for Nonprofits plugin support the full fundraising lifecycle. She can research donors, foundations and companies and surface open grants, with sources cited. She can forward the RFP and get a breakdown of eligibility, requirements and what it would take to compete. If she applies, the plugin turns the RFP into a requirements list and a first draft built from her program's own material. Grant reports include sources for their figures. For relationships, she can get a brief before a funder call, a write-up and thank-you note afterward, donor updates in her voice, and a stewardship plan when she asks how to re-engage donors.